A file that never loaded, a file picked up from an unexpected location, and a file overridden by another one are the usual explanations for a configuration that seems to have no effect. These three account for most cases in Claude Code where an instruction gets ignored or a feature you set up, such as a hook, skill or MCP server, is absent. Telling them apart means looking at what the session really loaded, which is the job of `/context`, `/doctor`, `/hooks` and `/mcp`.